**`/status` and `/config` in Claude Code 2.1.327**

The `/status` command in Claude Code gained a list of setup problems in version 2.1.327. That list covers broken agent, skill, command and output style files, keybinding errors, an unavailable sandbox, ignored permission settings, and hook matchers that never match. In the same release, `/config` gained a note that appears when other settings override one of its rows.

```
/status
/config
```